**Q: I list Sentry teams at `/api/0/organizations/{org}/teams/`, so a single team lives at that path plus the team name, correct?**

Not according to the sentry-api skill's reference in Anthropic's claude-tag-plugins repository. The organization path lists teams with GET and creates them with POST (body `name` and `slug`), but a single team is addressed under a different prefix:

```
GET/PUT/DELETE /api/0/teams/{org}/{team}/
GET            /api/0/teams/{org}/{team}/members/
GET/POST       /api/0/teams/{org}/{team}/projects/
```

`members/` shows team membership, and `projects/` covers the projects assigned to the team. For people across the whole organization, `GET /api/0/organizations/{org}/members/` lists org members with their roles, and `GET /api/0/organizations/{org}/users/` lists members with linked team info.